# Scoping note: which inputs of a field-inspection app can be tested on Claude

An inspection app lets technicians submit a typed note, a photo, a voice memo and an attached report. The team wants to evaluate Claude by redirecting its OpenAI SDK client to Anthropic's compatibility layer, which is designed for testing and is not considered production-ready for most use cases.

**Typed notes and photos are in scope.** A `user` message may hold a plain string or an array of `text` and `image_url` parts. For images, `url` is fully supported. The `detail` sub-field is ignored, as is the message's `name`.

**Voice memos and attachments are out.** A content part of type `input_audio` or `file` makes the request return a 400 error, so these parts have to be filtered out before sending. PDF processing is a feature of the native Claude API.

**Similar names, different outcomes.** The top-level `audio` and `modalities` request fields raise no error; the layer ignores them. It also ignores `user`, `metadata`, `store`, `service_tier` and `prediction`, along with `seed`, `logit_bias`, `frequency_penalty`, `presence_penalty`, `logprobs` and `top_logprobs`.

**Other settings that stop a request.** The layer also returns a 400 error for `n` other than 1, for `temperature` sent together with `top_p`, for `thinking` set to `{"type": "adaptive"}`, and for any `response_format` besides `json_schema` with `strict: true`.

**Volume.** Replaying a month of submissions counts against Anthropic's standard rate limits for the `/v1/messages` endpoint, which are the limits that calls through the layer follow.